**Chaining REST and webhook skills in the Zoom plugin**

Anthropic's knowledge-work-plugins repository on GitHub contains a partner-built Zoom plugin for Claude. Among the references of its general skill is a guide titled "Automatic Skill Chaining: REST API + Webhooks". The guide offers executable patterns for workflows that combine synchronous REST API operations, covered by the `zoom-rest-api` skill, with asynchronous event processing, covered by the `zoom-webhooks` skill.

Skill selection is done by a TypeScript function, `chooseRestWebhookChain(query)`. It lowercases the query and runs two regular expressions. The REST test looks for `create meeting`, `update meeting`, `list users`, `rest api` or `/v2/`. The webhook test looks for `webhook`, `event`, `meeting.started`, `participant` or `real-time update`. The resulting chain always opens with `zoom-general`. If either test passes, `zoom-oauth` comes next, followed by `zoom-rest-api` when REST is needed and `zoom-webhooks` when webhooks are needed. The function returns a `SkillChain` whose `selectedSkills` and `executionOrder` hold the same list.

The guide's reference architecture has one path for each kind of work. On the synchronous path, a client or API caller talks to an Orchestrator API, which relies on three parts: an OAuth token manager, a REST API worker that creates and updates meetings, and persistence for meeting state and idempotency keys. The caller gets an immediate REST result.

The asynchronous path, called the Zoom Event Pipeline, begins at Zoom itself. Events arrive at a webhook ingress, which verifies signatures and handles URL validation. They then pass to a queue, on to event processors, and finally to state projection and downstream notifications.